# Worked example: filling in the first Deal Desk route

The Deal Desk starter app, found at `production-ready-agent/starter` in Anthropic's cwc-workshops GitHub repository, is what participants build during a workshop on Claude Managed Agents. The UI, the event reducer, the agent definitions and the provisioning scripts arrive finished. The route handlers in `app/api/` are left as stubs, marked with seven TODOs that participants complete one at a time.

Start the app once setup is done:

```bash
bun install && bun dev
# open http://localhost:3000
```

The left rail, which lists sessions, shows a red error block at first. A stubbed handler already parses its request and then ends with `return stub("TODO n", "...")`. That call returns a 501, and the UI displays the message so the participant knows which TODO to fill in. A comment above the stub sketches the SDK call.

For TODO 1, open `app/api/sessions/route.ts` and write the code between the comment and the stub line:

```ts
export async function GET() {
  // TODO 1 — list sessions for the left rail.
  //
  //   const page = await client.beta.sessions.list({ limit: 30 });
  //   return Response.json(page.data);

  const page = await client.beta.sessions.list({ limit: 30 });   // ← your code
  return Response.json(page.data);

  return stub("TODO 1", "client.beta.sessions.list()");          // ← now unreachable
}
```

The new code asks the Managed Agents API for a page of sessions with `limit: 30` and returns `page.data` as JSON. Because it returns first, the stub line can stay in the file and simply never runs. The left rail polls this route, so the error clears and sessions appear without a browser refresh.